Mid-loop request changes in the Claude SDK tool runner (beta), which automates tool calls and conversation state, fall into a few kinds. The output token limit can be changed while the loop runs. Appending messages, retrying a turn, and editing a tool result before it's first sent are also possible, though support for these depends on the SDK. Shortening the history is done by compacting the conversation. Content that the runner has already sent is best left unedited, because such an edit can fail.